Claude Managed Agents has four core resources, according to Anthropic's "Ship Your First Managed Agent" workshop: agents, environments, sessions and events. They head the workshop README's list of what it teaches. All four come up in Part 1, where Claude Code fills in functions for an environment, the agent, a session and the event stream loop to bring the dashboard's offline SRE Agent panel online.